AI Fluency for Scientists, a beta course on Claude Academy, gives scientists three questions to ask before sharing anything with an AI tool such as Claude:

- Whose data is it?
- Could the data identify a person?
- Does your agreement with this tool cover this data?

The course notes that some sharing decisions are easy and many are not, and these questions help with deciding.